While reviewing a teammate's pull request, Oskar notices a tool written as "Web_Fetch" in the list that stops certain results from supplying links to their agent. He wonders whether the capital letters matter.

They do. The configuration is for the Anthropic Terraform provider's `anthropic_beta_bedrock_agent` resource, a Managed Agents agent on Amazon Bedrock. Under `web_fetch.url_sources.server_tool_results`, `only.tools` lists tools whose results contribute URLs that may be fetched, and `except.tools` lists tools whose results do not. Every entry in either list requires a `name` string. That name is compared exactly, so upper and lower case letters count as different, and "Web_Fetch" is not the same as "web_fetch". In these lists each name must be "web_search" or "web_fetch".

Oskar asks for the lowercase spelling:

```terraform
server_tool_results = {
  except = { tools = [{ name = "web_fetch" }] }
}
```